Zocks integrates with other systems, but its MCP tools return only its own meeting data. For that reason, Claude must not credit a CRM or a planning platform with a fact that the Zocks connector did not itself return. What does come from the meeting-intelligence tool is labeled with the date of the meeting, and with a meeting ID when one is returned. Both requirements are written into `/pre-meeting`, the client review prep skill in Anthropic's Claude for Financial Advisors plugin.